**Who could have disabled our Security Center?**

*Someone switched off our Security posture page in claude.ai. Who has the rights to do that? A dozen people hold Can manage.*

Members whose only access is **Can manage** couldn't have done it. That setting, in the **Security posture** row of a custom role, covers seeing the page, attesting, and clearing attestations, but not the off and on control. **Can view** doesn't include it either.

Look at your **Owner** and **Primary owner** members, and at anyone whose custom role has **Owner access**. Those are the only members who can turn the page, headed **Security Center**, off and on.

Check your integrations too. Once the page is off, the Compliance API's Security posture endpoint returns 404 for your organization, and it keeps returning 404 until the page is turned on again.